When a business owner's HubSpot plan lacks social scheduling, finished posts still need a route to publication. One answer is a CSV file that carries the planned dates, captions and images and can be imported into Buffer or Later. This fallback, called the CSV path, appears in the worked example for the social-content-engine skill in Anthropic's small-business plugin (knowledge-work-plugins repository). There the owner of a fictional HVAC company has HubSpot Starter and is told, "Your HubSpot plan doesn't include social scheduling," before being handed `content-calendar-july.csv`.